**New to Claude Code and I prefer the keyboard. In fullscreen mode, how do I select text or follow a link? And can screen reader users add a comment when asked for permission?**

Claude Code 2.1.348 added keys for both fullscreen tasks. Press `Shift+Left` while the prompt is empty, and a cursor appears that you can select text from. Press `Ctrl+]` to open the link under that cursor.

The same release added a note field to permission prompts in screen reader mode. The order matters there: select one of the prompt's options first, and then press Tab to reach the note field.